The athenaPatient MCP connector, listed on the Claude marketplace as athenahealth (beta), links Claude to a user's athenahealth medical record and provides 13 tools. Every tool name begins with the prefix `get_patient_`:

- `get_patient_allergies_and_intolerances`
- `get_patient_care_plan`
- `get_patient_current_health_conditions`
- `get_patient_current_medications`
- `get_patient_diagnostic_reports`
- `get_patient_encounter_notes`
- `get_patient_encounters`
- `get_patient_goals`
- `get_patient_info`
- `get_patient_lab_results`
- `get_patient_procedures`
- `get_patient_vaccinations`
- `get_patient_vitals_observations`